"What do I pass to the constructor?" a Python developer at a board-game café chain asks a teammate. She is wiring up a Claude agent on AWS to plan tournament brackets, and she has an access key and a secret copied into a scratch file, ready to paste.

She can pass nothing. For Claude Managed Agents on Amazon Bedrock (beta), the Python SDK client is created like this:

```python
from anthropic import AnthropicBedrock

client = AnthropicBedrock()
```

The empty call works because the client looks up credentials through the default AWS credential chain. The setup lives in her environment: credentials from an IAM role, `AWS_REGION` set to a region where Claude Managed Agents is available, and `AWS_BEARER_TOKEN_BEDROCK` unset so that the client signs with the AWS credentials. After that, `client.beta.agents`, `client.beta.sessions` and `client.beta.memory_stores` are the resources she works with.